Should Java code pass a Claude model as a string or as a constant? In the Anthropic Java SDK, strings passed through `of(...)` or a builder's `String` overload mainly bridge a gap: the value is undocumented or not yet supported, and no SDK release includes it so far. When the value is already in your SDK version, auto-complete and deprecation warnings make the typed form the better choice, for example `Model.CLAUDE_OPUS_5`.

```java
import com.anthropic.models.messages.Model;

Model notYetInSdk = Model.of("some-new-model"); // placeholder name
Model preferred = Model.CLAUDE_OPUS_5;
```